**Q: We have our own agent loop and don't use `tool_runner`. Can the computer toolset still work in the Anthropic Python SDK?**

Yes. Pass your driver, an instance of a `BetaAbstractComputerToolset20260801` subclass (`desktop` below), in the `tools` of `client.beta.messages.create()`. In the reply (`message`), pick out the `tool_use` blocks that belong to the toolset and answer each one with `desktop.tool_result(tool_use)`.

```py
uses = [b for b in message.content
        if b.type == "tool_use" and b.toolset_name == desktop.toolset_name]
results = []
for use in uses:
    if results and results[-1].get("is_error"):
        results.append({
            "type": "tool_result", "tool_use_id": use.id, "toolset_name": use.toolset_name, "is_error": True,
            "content": "Not executed: an earlier computer action in this turn failed.",
        })
    else:
        results.append(desktop.tool_result(use))
```

A refusal or failure comes back as an `is_error` result. After one appears, your loop must not run the turn's later computer actions, which is what the `if` branch enforces.